**A framework for mission, community and team**

Protecting the mission, respecting the community, and letting the team use AI responsibly and effectively are the three aims of an AI governance framework that a nonprofit can build with Claude. The organization describes its work, uploads existing policies such as its data privacy policy and code of ethics, and has legal counsel check the draft against its jurisdiction's requirements before board adoption. Claude Academy lays out this process in the use case called "Generate an AI policy".